**Q: My understanding is that the SmartBear plugin for Claude only handles Swagger. Our team also uses Zephyr and PactFlow, so is it useless for those?**

That understanding is mistaken. Swagger is one of nine SmartBear tools that the plugin's Claude marketplace listing names, and both Zephyr and PactFlow are among them. The nine are BearQ, BugSnag, Collaborator, PactFlow, QMetry, QTM4J, Reflect, Swagger and Zephyr. The listing introduces these names with the word "including." Claude connects to each of them through the SmartBear MCP server, so a team working with Swagger, Zephyr and PactFlow finds all three covered by the same SmartBear plugin.